`client.messages.create()` in the Anthropic Python SDK serves as the connection test in the Claude Cookbook Skills notebook (October 14, 2025). Here `client` is an `Anthropic` client and `MODEL` defaults to `claude-sonnet-4-6`:

```python
test_response = client.messages.create(
    model=MODEL,
    max_tokens=100,
    messages=[
        {
            "role": "user",
            "content": "Say 'Connection successful!' if you can read this.",
        }
    ],
)
print(test_response.content[0].text)
print(test_response.usage.input_tokens, test_response.usage.output_tokens)
```

The reply text comes from `content[0].text` on the response, and token counts come from `usage.input_tokens` and `usage.output_tokens`.